**I'm new to the Claude Python SDK. What does a full call look like that trims both thinking and web search results as a conversation grows?**

Use context editing, the beta Claude API feature that clears older content on the server. Call `client.beta.messages.create`, pass the beta name in `betas`, and list two edits, with thinking clearing first as required:

```python
import anthropic

client = anthropic.Anthropic()

response = client.beta.messages.create(
    model="claude-opus-5-6",
    max_tokens=16000,
    messages=[{"role": "user", "content": "Summarize recent quantum error correction breakthroughs."}],
    tools=[{"type": "web_search_20250305", "name": "web_search", "max_uses": 5}],
    betas=["context-management-2025-06-27"],
    context_management={
        "edits": [
            {
                "type": "clear_thinking_20251015",
                "keep": {"type": "thinking_turns", "value": 2},
            },
            {
                "type": "clear_tool_uses_20250919",
                "trigger": {"type": "input_tokens", "value": 50000},
                "keep": {"type": "tool_uses", "value": 5},
            },
        ]
    },
)
```

The first edit retains thinking blocks for the last 2 assistant turns. The second starts removing tool results once the prompt passes 50,000 input tokens and leaves the 5 newest tool uses in place.